A regulatory counsel at a manufacturer finds that one obligation in a new rule fits nothing the company has ever written down. Must someone now write a whole new document?

Not necessarily, according to the `policy-diff` skill in the regulatory-legal plugin of Anthropic's claude-for-legal repository. The skill has Claude list requirements with no matching policy separately, under the heading "New policy needed", with three options:

```markdown
No existing policy covers this. Options:
- Draft new policy (suggested owner: [whoever owns the closest topic])
- Add to existing [related policy] as a new section
- Determine this doesn't need a policy (one-off compliance, not ongoing)
```

The first option proposes an owner based on who already handles the nearest topic. The second extends a related policy. The third applies where compliance is a one-time act rather than an ongoing duty. The choice among them stays with the lawyer.